The owner of a small catering business needs three new forms on his website: one for people asking for a price, one for booking a tasting, and one for a newsletter list. He wants the drafts based on his own company's site. The Form Design & Copy plugin from Automations.app, listed in the Claude plugin marketplace, works from inputs he already has. He gives it his website URL and, if he has one, a brand kit, which the listing marks as optional. From those, the plugin drafts forms of the types it covers: lead capture, email signup, contact, quote request, demo, booking, and event registration. His three needs map onto quote request, booking, and email signup. Since the brand kit is optional, he can start with the URL alone.